A claim against a supplier is commercially serious, and a tie between two explanations is not a lead. For that reason a material-related cause that only shares first place does not start the sourcing workflow called Chain 5 in Anthropic's Claude for Manufacturing plugin. The tie is stated, the cheapest separating test is named, and the supplier-caused flag waits for that test. Only when purchased material is the leading candidate is the flag emitted, in the shape set by `shared/contracts/supplier-caused-flag.md`. These instructions to Claude come from the plugin's `root-cause-capa` skill, published in anthropics/claude-plugins-official.